**Catalog: which systems Cyera's Claude workflows draw on**

Joe Tustin, Principal Technologist for Applied AI at Cyera, calls Claude the company's "aggregator." He lists Snowflake tables, Salesforce data, Google Drive files and Slack conversations among its connections, and he holds that sitting at the center of everything makes Claude much more powerful. The workflows that he and VP of AI Steve Klementowski described can be sorted by the systems involved.

**Salesforce.** Ahead of a New York event, marketing leadership queried every opportunity and contact in the tri-state area. The result was a list of 3,500 people matching the target demographic, and every salesperson was sent their list. Tustin said attendee confirmations climbed from maybe 105 to over 400 in a single day.

**Asana.** Gatekeeper agents inspect tickets for errors before letting them in. Tustin traced the idea to design-team tickets that bounced back and forth because people had not attached their Figma files.

**Slack, calendar, Google Drive, Notion, past call recordings and Snowflake.** Klementowski's direct-message triage, which he starts manually, determines whether he needs to respond to each DM, researches across these systems, and writes a draft. He goes into Slack and hits send, saving probably 30 minutes per run by his estimate.

**Previously posted content.** Each new post by the privacy and GRC (governance, risk and compliance) analyst prompts his Claude agent to scan all earlier posts in the domain, flag what is now outdated, and assign him tickets to fix it. Per Tustin, a roughly monthly chore became an automatic weekly one.